**When the person praising a product is connected to the advertiser**

A material connection between someone giving a testimonial or review and the advertiser is typically something to disclose, in the view of Anthropic's claude-for-legal repository. Two questions remain open after that: what form the disclosure takes and where it is placed. Claude is instructed to research the current rules on both points. The guidance appears in marketing-claims-review, the product-legal plugin's skill for checking marketing copy.